**Q: Claude can already write code. So why would I bother with a Skill for something like building an Excel file? Wouldn't it just write the script itself every time?**

It could generate code from scratch, but a Skill lets it skip that. Claude Skills are packages of instructions, executable code and resources, and the code they include takes the form of proven helper scripts: tested, working code that Claude can use immediately.

Reusing those scripts has three payoffs. It saves time, because Claude uses an existing solution instead of writing a new one. It reduces errors, because the scripts were tested beforehand. It also makes results more consistent. Skills need the code execution tool enabled.